**I edited the scope list and now the local Microsoft 365 connector has vanished from Claude Desktop entirely. What happened?**

Check the list for a scope name that the connector doesn't recognize. The `scope` field in the `managedMcpServers` entry accepts only scopes that the connector can use. If even one name is unrecognized, the whole entry is rejected at configuration load, and the connector does not appear.

Open the app's main log, where an error lists the valid scope names. Compare your list against it and fix or remove the name that doesn't match.

App version can also cause a whole-entry rejection: `User.Read.All` and the four OneNote scopes (`Notes.Read`, `Notes.Read.All`, `Notes.ReadWrite`, `Notes.ReadWrite.All`) need Claude Desktop 19.9903.0 or later.